**Q: We're a commercial plan. The Prior Authorization Review Skill will check requests against our own coverage policies, right?**

No. The Prior Authorization Review Skill in Anthropic's Claude for Healthcare plugin sources its coverage policies from Medicare LCDs and NCDs (Local and National Coverage Determinations), which it retrieves through the CMS Coverage MCP Connector. The skill's disclaimers warn that when a review is for a commercial or Medicare Advantage plan, payer-specific policies may differ from those Medicare policies and are not applied. So a recommendation for one of your commercial members reflects Medicare coverage policies, not your plan's own. Like every recommendation from the skill, it is a draft that requires review and confirmation by appropriate professionals.